**Q: I never enabled thinking, so the first content block from Claude Haiku 5.5 should always be my answer text, and my old token estimates still hold. Correct?**

Neither assumption is safe. On Claude Haiku 5.5, launched October 7, 2026, adaptive thinking is on by default, so a response can begin with `thinking` blocks even though you never asked for them. Code that treats the first block as the answer can pick up the wrong block. The text of those `thinking` blocks is omitted unless you set `thinking.display` to `"summarized"`.

Token counts change as well. Claude Haiku 5.5 uses a tokenizer that produces more tokens for the same text, so estimates measured on Claude Haiku 4.5 will run low and should be measured again.